`cachedGet` is the example function for caching Zoom API GET responses in the Zoom plugin's rate-limits reference (Anthropic's knowledge-work-plugins repository). It keeps each URL's parsed data and a timestamp in a `Map`, and returns the stored copy while it is younger than `CACHE_TTL`, set to 60000 ms (1 minute).

```javascript
const cache = new Map();
const CACHE_TTL = 60000;  // 1 minute

async function cachedGet(url, options) {
  const cached = cache.get(url);
  if (cached && Date.now() - cached.timestamp < CACHE_TTL) {
    return cached.data;
  }
  
  const response = await fetch(url, options);
  const data = await response.json();
  
  cache.set(url, { data, timestamp: Date.now() });
  return data;
}
```